**Comparison: one read and two writes in TRES Finance settings management**

The tres-settings-management skill of the TRES Finance plugin for Claude Code scripts several workflows for Claude against the TRES MCP GraphQL API. Three of them show how a question differs from a change.

| Request | Scope | Approval step |
|---|---|---|
| What pricing source is configured? | Organization | None listed |
| Enable Arbitrum | Platform | Yes |
| Add balance diff for a native asset | One wallet | Yes |

The pricing question takes a single query:

```graphql
admin { organizationSettings { pricingApiSource peggedStableCoinsToFiat { assetName currency } pricingApiSourcePerAsset { assetName pricingApiSource } } }
```

From the result, Claude is to report three things: the default source, any overrides set per asset, and the pegged stablecoins.

Enabling Arbitrum modifies data, so the workflow is longer. Claude checks `admin { disabledPlatforms }` for ARBITRUM, displays "ARBITRUM: Disabled → Enabled" and requests approval before executing:

```graphql
setPlatformCollectionStatus(platformCollectionStatuses: [{platform: ARBITRUM, enabled: true}])
```

Balance diff, also called balance rollup, is balance-diff-based activity tracking for specific assets. Because this request targets one wallet, it needs an extra opening step: resolving the wallet address to an `id`. Claude then reads the wallet's current `platformSettings`, describes the planned rollup and waits for approval. The skill's Ethereum example ends with:

```graphql
setPlatformSettings(platform: ETHEREUM, internalAccountId: {id}, balanceRollupSettings: {assetIdentifiers: ["native"], interval: DAILY})
```

Here `"native"` stands for the chain's native asset.